**Fixed the bug that made our receiver fail, but Anthropic had already switched the organization webhook off. How do I get deliveries flowing again?**

Send an update that sets the state back to enabled. The same request works whether your team disabled the endpoint or Anthropic did so automatically:

```
POST /v1/organizations/webhooks/{webhook_endpoint_id}
anthropic-beta: webhooks-2026-10-07

{"state": "enabled"}
```

This is an Admin API request, and organization webhooks are in beta on the Claude API. The endpoint's `disabled_reason` field says why Anthropic disabled it. Events skipped during the disabled period aren't sent afterward, so once the endpoint is on, check your keys, buckets, or user profiles directly to catch up.